**`thinking: {"type": "between_tools"}`: exclusive to Claude Sonnet 5.5**

`thinking: {"type": "between_tools"}` is accepted by Claude Sonnet 5.5 and by no other model, so your own retry on a fallback model has to change it. You can leave out `thinking`, or you can set a type that the fallback model accepts. The choice affects the credit token that redeems fallback credit. The token survives only if `thinking` is left out, and even then only when the refused request sent `server-side-fallback-2026-07-01`.